**I assumed Cyera's privacy analyst still updates his old content by hand whenever sales complains. Has Claude changed that?**

It has changed how the outdated material gets found. Joe Tustin, Cyera's Principal Technologist for Applied AI, said the company's privacy and GRC analyst produces a lot of highly technical content that goes stale when a new policy is released, and sales would tell him when something was incorrect. Now he has a Claude agent. Whenever he posts something new, the agent scans everything previously posted in that domain, calls out what is outdated, and opens tickets assigned to him. He still makes the fixes, but a task he might have done once a month runs automatically every week.